**My rubric is a Python string. How do I get it into the Files API for a Claude Managed Agents outcome?**

Write the string to a markdown file, then upload that file with the Python SDK's `client.files.upload`:

```python
from pathlib import Path

from anthropic import Anthropic

client = Anthropic()

RUBRIC = """# DCF Model Rubric

## Output Quality
- All figures are in a single .xlsx file with clearly labeled sheets
"""
Path("/tmp/rubric.md").write_text(RUBRIC)

rubric = client.files.upload(file=Path("/tmp/rubric.md"))
print(f"Uploaded rubric: {rubric.id}")
```

Afterward, `rubric.id` identifies the uploaded file. A rubric holds the criteria that a grader scores the agent's work against in an outcome, which is a beta feature. Reference the upload on a `user.define_outcome` event as `"rubric": {"type": "file", "file_id": rubric.id}`, and reuse it across sessions.